**Q: I just found the CoCounsel Legal plugin. Do I have to say "Westlaw Deep Research" by name for its research skill to apply?**

No. Naming Westlaw Deep Research is one trigger for the `cocounsel-legal:deep-research` skill, but its description lists others. The skill is meant to be used when a user specifically requests legal research, when a user asks for CoCounsel Legal support, or when a user asks a question that requires explaining, analyzing, or synthesizing U.S. law. A question about how a state's courts apply a doctrine would fit that last trigger without mentioning any product. Once in use, the skill is written to run the full research cycle autonomously, in three stages it calls start, poll, and report.